Roughly once a week, the intake tool at a veterinary clinic crashes while turning a pet owner's free-text message into a record with species, age and symptoms. Its developer is puzzled, since the Claude API request uses structured outputs, which ask for output that follows a schema, and the code parses the result immediately.

The crash has a documented cause. When a safety classifier declines a request, the response is still a 200, but it carries `stop_reason: "refusal"`. A refusal takes precedence over the schema, so what comes back might not match it. The fix is an ordering change: read `stop_reason` first and parse afterward. In Python, with the response body loaded as a dictionary and two functions of the clinic's own:

```python
if response["stop_reason"] == "refusal":
    flag_for_front_desk(response)
else:
    parse_intake_record(response)
```